**Toolset execution: serial, with no override**

A toolset from Claude's Python or TypeScript SDK, whether the beta browser toolset or the beta computer toolset, executes its calls singly. If Claude issues several calls to the same toolset, they do not overlap. The behavior cannot be disabled, and none of the constructor options, such as `configs` or `tool_configs` (`toolConfigs` in TypeScript), offers a way around it.